change-automation is a skill in the Workflow Builder for GoHighLevel plugin from the Claude marketplace, and it edits GoHighLevel workflows that already exist. The changes it handles include a message text, a wait, a condition, the sending hours, or a step to be added or removed. Before saving anything, it shows the user both the old version and the new one.